A team comparing two prompts for its Claude app will want the eval report to show spending and to mark responses that were truncated. The report can supply that information only if the right data was saved while the cases ran. So the runner, the script that feeds inputs to the app, needs to store three fields case by case: `model`, `usage` and `stop_reason`.